# Fix it yourself or call Anthropic? Sorting EFS bucket problems

With customer-owned storage in Enterprise Frontier Safeguards (EFS, beta), Anthropic writes Sealed Safety Data to your Google Cloud Storage bucket. Some problems have a repair that you run, and others belong with your Anthropic account team.

## Repairs in your hands

| Cause | Repair |
| --- | --- |
| Altered grants or settings | Repeat the apply with identical values, checking that the plan destroys nothing. |
| Custom role deleted | Run `gcloud iam roles undelete` within 7 days, since an apply can't bring the role back. |
| Key version disabled | Run `gcloud kms keys versions enable`, preceded by `restore` if destruction is scheduled. |

Even with a repair in hand, report the failure to the account team as soon as you can. Restore within about 46 hours of the failed request and keep each workspace on the bucket, or the data can be lost.

## Cases for the account team

- The bucket stopped working for a reason outside the table.
- You sent test requests, yet listing `slab/` still stops with "One or more URLs matched no objects."
- The workspace you just changed shares its bucket with one that already sends data, so new objects can't confirm the change. Ask before sending real traffic.

## The check behind both lists

Substitute the `bucket_name` and `organization_id` from your apply command:

```bash
gcloud storage ls gs://acme-claude-retention/8a3f2c1e-5b7d-4e9a-a1c6-2f4e8d0b7c35/safeguards-data/slab/
```

New objects in this listing are your failure detector. Emails and the bucket's status can't be relied on, and `status.healthy` in the Admin API may still say `true` after a breakdown. The listing covers Sealed Safety Data only, so it tells you nothing about Transcripts or Safety Cases.